**Ordering an instruction and a numeric question**

When the requested answer is a bare number and the application also has an instruction to give, the instruction leads and the question follows, both inside the user message of the Claude API request. Other arrangements carry a risk that the model gets the calculation wrong. This ordering advice concerns one model, Claude Sonnet 5.6.